Agencies that build websites are the stated audience of one plugin listing in the Claude marketplace on claude.com. That listing describes a website builder platform meant for agencies and offers an extension through which Claude users can create sites and handle client management from a conversation. The platform is called Lindo AI, and the description of it as an agency website builder comes from the listing itself.